# How to write a benchmark decision rule with Claude

This procedure comes from lesson 39, "Decide what each score would change" (3 minutes), of the Claude Academy course AI Fluency for Scientists (beta). It assumes that you already have a personal benchmark, meaning a set of your own tasks for testing models, saved as a benchmark skill. It also uses your course chat, the conversation with Claude where you do the exercises.

A benchmark result is useful only if it changes what you do. The goal is one rule, written in advance, that says what a better result would change.

**1. Ask for options.** In the course chat, send:

```
Run my benchmark, and look at the items you fail. If a future model passed them reliably, what could I do differently in my work? Give me three rules in this form: when this item passes this reliably, I will make this change and keep this check.
```

**2. Choose one and challenge it.** Take the rule that matters most to you and ask what would go wrong if you acted too early. Demand more passing runs in a row when a mistake would cost more. Any check that protects patients or that a regulator requires must stay.

A finished rule looks like this: "When this item passes three runs in a row, I will stop checking every plate and check one in five."

**3. Save it.** In the same chat, send:

```
Add the final rule to my benchmark skill.
```

**4. Rerun later.** When the next model comes out, run the benchmark again and let the rule tell you what to do.